The cookbook-audit skill in the anthropics/claude-cookbooks repository defines a workflow of eight steps for auditing a cookbook notebook:

1. Read the style guide, `style_guide.md`.
2. Identify the notebook, asking the user for the path if none was provided.
3. Run the automated checks.
4. Review the markdown output that the checks generate.
5. Review manually against the style guide and rubric.
6. Score each dimension.
7. Generate the report.
8. Provide specific examples of improvements, with line references, using the style guide templates.